**Claude's in-chat preview**

Claude's in-chat preview displays a simplified version of what Claude created. The actual file, whether a Word document, a spreadsheet or an artifact, contains formatting, features and design elements that may not show up in that preview. Because of this gap, open the real file and look at the complete work before asking Claude to revise anything.